`default_inference_geo` and the per-request `inference_geo` parameter are the two places where a Claude Messages API user sets inference geo, meaning the location where model inference runs. The parameter goes on an individual `POST /v1/messages` call to a Claude 4.6 or later model and applies to that call. The workspace setting `default_inference_geo` is the fallback, used whenever a request leaves the parameter out.